**Q: My MCP app widget is about 700px tall and has a scrolling list inside a scrolling panel. I figured layout was left to the developer for Claude connector directory listings. Am I fine?**

No, that widget misses two requirements. The `build-mcp-app` skill's directory checklist, in the `mcp-server-dev` plugin of anthropics/claude-plugins-official, sets four layout rules for a widget, the interactive UI rendered inline in chat:

- Inline height of at most 500px
- No nested scroll containers
- Touch targets of at least 44pt
- WCAG-AA contrast in both the light and dark themes

A 700px height exceeds the 500px limit, and a scrolling list inside a scrolling panel is a nested scroll container. Each checklist item is a hard review criterion, so fix both and check touch targets and contrast as well.